**A large download at the first new conversation**

A download of more than 1 GB from `downloads.claude.ai` can begin when a user starts their first new conversation in Claude Desktop on third-party platforms (3P). Networks where a firewall or proxy restricts downloads have to be adjusted to permit it. It occurs with Unified Claude, the combined **Claude** tab for chats and tasks, turned on, and on devices able to run Claude's virtual machine that don't yet have the file. What they fetch is the VM workspace bundle.